UKG Bryte, the Claude plugin for an organization's UKG HR and workforce data, has one listed write capability: submitting time-off requests. It submits a request only after the user has confirmed the details. The rest of what its listing describes is read access, such as the employee directory, org charts, time-off balances and request status.